**Q: Handsontable Skills is marked Verified in the Claude marketplace. That refers to the developer's identity being checked by Anthropic, right?**

Yes. Verified is the developer tier shown on the Handsontable Skills listing, and the marketplace explains it this way: "Verified plugins come from developers whose identity Anthropic has verified." So the developer behind Handsontable Skills is one whose identity Anthropic has confirmed. The same listing places the plugin in two categories, Code and Databases. The plugin itself supplies Claude skills for Handsontable DataGrid, a JavaScript data grid component, and for HyperFormula, a headless spreadsheet calculation engine.